**My MCP client kicks off a long job on the server and needs the result later. I was planning to subscribe to a "job finished" event with MCP Events. Good idea?**

Use MCP Tasks for that. When a Model Context Protocol client is waiting for the result of a long-running operation that it started itself, Tasks is the feature to use instead of Events. MCP Events, an extension in Beta, is aimed at things that happen in upstream systems when nobody is asking, such as a new email, a repository push or a production incident. A quick test is to ask who started the work: your client launched this job and is waiting on its outcome, so it belongs with Tasks.